**Distributing MCP allowlists and denylists from the admin console**

An administrator who wants to permit some MCP servers in Claude Code and block others, working from the claude.ai admin console, puts permitted servers in `allowedMcpServers` and blocked servers in `deniedMcpServers`. The mechanism that carries both lists from the console to users is called server-managed settings. Users can still broaden the allowlist in their own settings unless `allowManagedMcpServersOnly` is also set to `true` in managed settings. In Claude Desktop, a session that starts before the app has fetched the server-managed lists can get servers that those lists block.